A museum volunteer is scripting a visitor guide that needs a bulleted packing list, a floor-plan picture, a fresh page for each gallery and a two-line address. Each of those touches a pitfall that Anthropic's docx skill lists for docx-js, the `docx` npm library that builds Word files. For the list, never type a literal `•`; use a `numbering` config with `LevelFormat.BULLET`. For the picture, `ImageRun` requires a `type:` value such as `"png"` or `"jpg"`. To start each gallery on a new page, the `PageBreak` has to sit inside a `Paragraph`. For the address, the skill says never to use `\n`, and to put each line in its own separate `Paragraph` element instead.